An infrastructure lead at a state revenue department already runs the department's workloads in its own cloud account. He would like to give engineers Anthropic's coding tool and desktop app through that same cloud, and he wonders what authorization such a setup would have.

Anthropic lists Claude Code and Claude Desktop as an option that government organizations can get through their own cloud. Its Claude for government page states the condition briefly: "Available through your cloud. FedRAMP High follows your region". FedRAMP High authorization on this route therefore depends on the region the department uses, which is what he should check first.

A separate option is Claude for Government, which runs in the Claude Desktop app and connects to a dedicated government environment inside Palantir's FedRAMP High boundary.